Selecting every column except one, in the sample ShopCo skill from Anthropic's `data` plugin, is done with `SELECT * EXCLUDE (column_to_exclude)`. When a name is case-sensitive, the sample wraps it in double quotes, for example `"Column_Name"`. A table is addressed by three parts, database then schema then table, which its queries show as `SHOPCO_DW.CORE.FCT_ORDERS`. These conventions come from the Snowflake dialect notes in the example skill that `data-context-extractor` generates for ShopCo, a fictional company.